**Q: I'm writing a parser for doc-extract output and treating `pages` as a required field. Every result has it, correct?**

No, `pages` should be treated as optional. The doc-extract skill in Anthropic's Claude for Healthcare plugin includes the `pages` field only when page markers exist in the extracted text. Those markers appear for paged formats, where the `text` field is page-anchored: the skill places a marker of this form between pages, with N as the page number.

```
=== [page N] ===
```

A result with markers carries a field such as `"pages": 12`. A result with no markers has no `pages` field, so the parser needs to handle its absence.